`did not return a version` can be reported by `claude update` or `claude install` in Claude Code. To see what the download server returns, run:

```bash
curl -s https://downloads.claude.ai/claude-code-releases/latest
```

In PowerShell, type `curl.exe` instead of `curl`. If the output is not a version number, allow `downloads.claude.ai` through the network filter or proxy, and then retry the update or install.